**Lab: two agents, two input styles, one listing**

In this lab you create beta Managed Agents agents with Anthropic's `ant` CLI, once from flags and once from a heredoc, and then inspect them.

**Part 1: flags only.** No stdin is needed; each tool gets its own `--tool`.

```sh
ant beta:agents create \
  --name "Research Agent" \
  --model '{id: claude-opus-5-6}' \
  --tool '{type: agent_toolset_20260401, default_config: {permission_policy: {type: auto}}, configs: [{name: web_fetch, enabled: true}, {name: web_search, enabled: true}]}' \
  --tool '{type: custom, name: search_docs, description: Search the docs, input_schema: {type: object, properties: {query: {type: string}}}}'
```

The web tools are on because this agent does web research; otherwise both would be false.

**Part 2: a heredoc.** This agent has no use for the web.

```sh
ant beta:agents create <<'YAML'
name: Shell Tutor
model: claude-opus-5-6
system: |
  Explain shell variables such as $HOME to beginners.
tools:
  - type: agent_toolset_20260401
    default_config: {permission_policy: {type: auto}}
    configs:
      - {name: web_fetch, enabled: false}
      - {name: web_search, enabled: false}
YAML
```

Quoting the delimiter as `'YAML'` disables shell expansion, so `$HOME` arrives as literal text. That quoting only governs the shell. `ant` itself still reads a body string starting with `@` as a file reference and sends the local file it names. If you ever fill a body with text from someone else, escape a leading `@` first; in JSON, write `\\@`.

**Part 3: check the result.**

```sh
ant beta:agents list --transform '{id,name,model}' --format jsonl
```

The output is JSON Lines, with every agent reduced to three fields: `id`, `name` and `model`. Both new agents should appear in it.